**How to Save a Copy of a Claude Doc Someone Shared With You**

Since Anthropic's December 2, 2026 update, recipients of a shared doc in Claude Docs can export most such docs themselves. These steps apply whether you were added as a viewer, a commenter, or an editor, and they also apply if you were invited from outside the organization of the person who shared the doc.

1. Go to the doc that was shared with you in Claude Docs.
2. Click **Export**.
3. Pick one of the six formats on offer:
   - Word
   - PDF
   - Markdown
   - HTML
   - plain text
   - Google Docs

Completing these steps gives you a saved copy in the format you chose.

Consider a freelance designer invited by a company to comment on a project brief. The designer belongs to a different organization and holds only commenter access. Under the December 2026 change, that designer can click Export and choose PDF to keep the brief on hand, assuming the brief is among the docs that can be exported. A teammate on the same doc with view-only access could click Export and choose Word instead.

Keep in mind that the export ability covers most shared docs rather than all of them. For further detail, Anthropic refers users to the Help Center.